A game studio generates character dialogue from a Python prototype and is porting it to a TypeScript web tool, a C# editor plug-in, and a Go server. The Python version wraps its calls in a `with` block so that declined requests are handled with a shared object, and the porting developer can't find the equivalent.

That object is the fallback state of the Claude SDKs' beta refusal fallback middleware, which retries refused requests on other models. Each language creates and passes it differently:

| SDK | Create | Pass |
| --- | --- | --- |
| Python | `BetaFallbackState()` | `with state:` |
| TypeScript | `new BetaFallbackState()` | The `fallbackState` request option |
| C# | `BetaFallbackState.Create()` | `using (state.Use())` |
| Go | `&betafallback.BetaFallbackState{}` | `betafallback.WithBetaFallbackState(state)` |

C# is the closest match to Python, since both use a block around the calls. The TypeScript port sets a request option instead, and the Go port calls `WithBetaFallbackState`.